`/copy` and `/export` are Claude Code commands for getting text out of a session, and they differ in scope. `/copy` puts the last response, or a selected code block, on your clipboard. `/export` covers the current conversation and saves it either to a file or to the clipboard.